# Design note: providing versus permitting GHES marketplaces in Claude Code managed settings

Managed settings hold organization-wide policy for Claude Code. For plugin marketplaces on GitHub Enterprise Server (GHES), the self-hosted GitHub option supported on Team and Enterprise plans, two settings do different jobs.

## Providing: `extraKnownMarketplaces`

This setting hands developers a marketplace so that they skip manual setup. The example below registers one called `internal-tools` with the `git` source type:

```json
{
  "extraKnownMarketplaces": {
    "internal-tools": {
      "source": {
        "source": "git",
        "url": "https://github.example.com/platform/claude-plugins.git"
      }
    }
  }
}
```

The URL is written in full since `owner/repo` would point at github.com. It uses HTTPS because an SSH clone breaks on machines that have not already trusted the GHES host key. Each machine clones with its existing git credentials. Where those are absent, no prompt appears, the clone fails, and the `/plugin` **Errors** tab gives the reason.

## Permitting: `strictKnownMarketplaces`

An organization that restricts which marketplaces developers can add does not need to enumerate its internal repositories. One entry with the `hostPattern` source type covers all marketplaces on the GHES instance. It goes in `managed-settings.json` or an equivalent MDM policy:

```json
{
  "strictKnownMarketplaces": [
    {
      "source": "hostPattern",
      "hostPattern": "^github\\.example\\.com$"
    }
  ]
}
```

## Support signal

A developer who reports a policy error from `/plugin marketplace add` on a GHES URL has run into restricted marketplace sources. The remedy is on the admin's side: add the `hostPattern` entry for the GHES hostname.